# Handover note: finishing our end-customer ZDR rollout

You are taking over the work of offering zero data retention (ZDR) on Claude to our eligible customers, whom Anthropic calls end customers. The remaining steps have a fixed order.

**1. Establish that access is on.** How we find out depends on the platform. For Amazon Bedrock, Microsoft Foundry, and Claude Models on Google Cloud (Google managed), we wait for our Anthropic account team to confirm it. Everywhere else, including the Claude API, we confirm the workspaces' retention settings ourselves and send a test request. No eligible traffic moves before this.

**2. Mark each eligible customer.** This is the Python SDK call. Substitute the customer's user profile ID and the ID of the eligibility list version they matched:

```python
import anthropic

client = anthropic.Anthropic()

profile = client.beta.user_profiles.update(
    "uprof_011CZkZCu8hGbp5mYRQgUmz9",
    policy_attestations={
        "efs_edc_20261119": {
            "type": "list",
            "eligibility_list_id": "elst_011CZkZEw1jJdr7oATSiWoB2",
        },
    },
    betas=["platform-efs-attestation-2026-11-05"],
)

print(profile.policy_attestations)
```

Keep the `betas` argument. The update is a beta method that needs the beta passed explicitly, and it returns `400` when the header is absent. The printed value shows the mark. To check a mark some other day, retrieve the profile with that same beta header.

One profile serves one customer. A mark vouches only for the company that was checked, so never recycle a profile, and send its ID on each request made for that customer.

**3. Move the traffic.** Route the marked customers through the workspace with ZDR.

**4. Only then announce it.** Sales will ask earlier. A customer can be told that ZDR applies once four things are true: access is on, their eligibility is recorded, their profile is marked, and their traffic has moved.